**Authentication for Remove Federation Rule Workspace**

The Remove Federation Rule Workspace endpoint of the Claude API, `DELETE /v1/organizations/federation_rules/{federation_rule_id}/workspaces/{workspace_id}`, requires an OAuth access token with the `org:admin` scope. Admin API keys are not accepted for it. A script that disables a workload identity federation rule for a workspace therefore has to send an `org:admin` OAuth token as its Bearer credential.